**Renaming a registered bucket's entry in the Claude API**

Status does not restrict renaming: whichever status an organization's External Storage is in, its name can be changed or cleared through the Claude API. External Storage here means a bucket in the organization's own cloud account that has been registered with the API. The change is a `POST` to `/v1/organizations/external_storage/{external_storage_id}`, and the beta reference lists it as Update External Storage.